**`api.eu.pagerduty.com` in Claude Tag**

`api.eu.pagerduty.com` is the host to use with the Claude Tag PagerDuty connector when the PagerDuty account is on the EU service region. It belongs in **Allowed websites**, one of the two fields on the connect form. That field is preset to `api.pagerduty.com`, so an admin with an EU-region account uses the EU host in place of the preset value.